A cloud engineer whose company uses Claude Platform on AWS copied a colleague's command for reading one past change in an agent's memory store. That command uses an API key and `api.anthropic.com`, while she works with AWS credentials.

On Claude Platform on AWS, the beta Retrieve a Memory Version request goes to a regional `aws-external-anthropic` host, is signed with curl's `--aws-sigv4` option and carries a session token and a workspace ID:

```bash
curl https://aws-external-anthropic.$AWS_REGION.api.aws/v1/memory_stores/$MEMORY_STORE_ID/memory_versions/$MEMORY_VERSION_ID \
    -H 'anthropic-version: 2026-10-21' \
    -H 'anthropic-beta: agent-memory-2026-07-22' \
    --aws-sigv4 "aws:amz:$AWS_REGION:aws-external-anthropic" \
    --user "$AWS_ACCESS_KEY_ID:$AWS_SECRET_ACCESS_KEY" \
    -H "x-amz-security-token: $AWS_SESSION_TOKEN" \
    -H "anthropic-workspace-id: $ANTHROPIC_AWS_WORKSPACE_ID"
```

The access key pair goes in `--user`. The response is a single memory version, one entry in that memory's history.